**Q: If we hook GitLab up to Claude Tag, what can Claude actually do there?**

Once GitLab is connected to Claude Tag, Claude can do four kinds of work: read the contents of repositories, manage issues, review merge requests and comment on them, and check the status of pipelines. These abilities are available from any channel where the GitLab connector applies. A connector is the credential an admin adds so Claude can reach an outside service. A teammate in such a channel could, for example, ask Claude to list a project's open issues or check whether a pipeline passed. All of this work goes through the GitLab API rather than through git.